The density rules in Anthropic's `k12-lesson-differentiation` skill, found in the k12-teacher-skills repository, limit the length of unbroken prose within a section. A section that runs past about half a page of continuous prose must be restructured, and three forms are offered: a table, bullets, or a split into two sections. The restructuring has to happen before any document is made, and the rule is a hard requirement for every document the skill produces.